**Q: To get model calls and web search working on a self-hosted Claude Managed Agents server, do I need to open outbound access to search engines and arbitrary websites?**

No. The server makes no connection of its own for web search or web fetch. The inference provider, the service that answers model calls, runs those tools where it offers them. Both stay off until you turn them on in the server's settings.

For model access, the server needs up to three kinds of destination:

- the inference provider itself
- the services that issue the server's credential for model calls, if it gets that credential from a service
- a cloud provider's service for listing models, if your provider lists its models on a separate service